AI Fluency for Scientists (beta), a Claude Academy course, shows how to extend feedback beyond your own expertise by having Claude assess its work through a different lens. Lesson 15 uses this prompt:

```
If you were a world-class expert in behavior change, focused on helping scientists change how they work by using AI, what recommendations would you give me that would help make these experiments more effective? Remember, my goal is to transform how I work to take advantage of the power of AI.
```

You then decide which recommendations to keep.